MCP Server Cards, metadata documents describing Model Context Protocol (MCP) servers before connection, address three pain points named in SEP-2127, a proposal created on 2026-01-21. First, users must manually configure a transport URL for each server. Second, clients cannot automatically discover which MCP servers a domain offers. Third, runtime discovery requires a configured transport and a live connection, so it cannot support domain crawling, indexing or pre-connection configuration.